A comics publisher owns the S3 bucket that receives its retained Claude conversations from a script-drafting tool on Amazon Bedrock. On Monday a file listing flagged transcripts shows up, and both the publisher and the tool's maker wait for the other to act.

This is a Safety Case under Enterprise Frontier Safeguards (EFS), which keeps retained prompts and responses in customer-controlled storage. When automated review finds possible misuse, a Case file is placed under `review-cases/` in the bucket. The party holding the bucket, here the publisher, should handle it: read the listed transcripts, investigate, and write a response to `review-responses/CASE_ID.json`, replacing `CASE_ID` with the Case's ID.

The deadline is 7 calendar days from the Case's arrival. If Cases stay unanswered and Anthropic can't reach the platform, the end customer might lose access to the models that EFS covers.